After his backpack was stolen with his laptop inside, a sales engineer named Tobias started listing everywhere his Claude account was signed in: two browsers, a phone, a desktop app, his terminal and a couple of work tools. He planned to sign out of each one by hand.

One action covers the whole list. Logging out of all active sessions, with the "Log Out" button in Settings > Account on the web version of Claude, signs him out immediately across all devices where he was logged in. That includes web browsers, mobile devices, desktop applications, Claude Code, and Claude in his tools, such as Claude in Chrome and Claude in Slack. API keys are the exception, since this logout doesn't affect them. Tobias has to do this at claude.ai in a browser, because the iOS and Android apps don't currently offer it.